Streaming, polling and webhooks are the three delivery methods for session events in Claude Managed Agents. Streaming opens a long-lived Server-Sent Events (SSE) connection at `GET /v1/sessions/{id}/events/stream` and delivers events in real time. Polling reads a paginated event list from `GET /v1/sessions/{id}/events`, which answers immediately. Webhooks reverse the direction of the call: Anthropic POSTs session state transitions to an HTTPS endpoint that you operate. In both paths, `{id}` is the ID of the session.